A screenplay-feedback tool charts the tokens its agent uses, and the input bar looks absurdly short for a 110-page script discussed over many turns. The chart plots only `input_tokens` from the session's `usage` field.

In Claude Managed Agents, in beta on the Claude API and Claude Platform on AWS, `input_tokens` counts uncached input only, across all model calls in the session. Cached traffic has its own fields:

```json
{
  "input_tokens": 5000,
  "output_tokens": 3200,
  "cache_read_input_tokens": 20000,
  "cache_creation": {
    "ephemeral_5m_input_tokens": 2000,
    "ephemeral_1h_input_tokens": 0
  }
}
```

`cache_read_input_tokens` is what was read from the prompt cache. `cache_creation` holds cache-creation tokens split by cache lifetime, one field for 5 minutes and one for 1 hour. `output_tokens` is the total output across all model calls. The chart should show the cache fields beside `input_tokens`.